Once a dog-walking marketplace drops a payment partner, its cleanup script removes the partner's stored key, sees a success response and marks the job finished. The agents run on a self-hosted Claude Managed Agents server that keeps secrets in the company's own secret manager.

The success response proves less than the script assumes. A request to archive or delete a vault or credential still succeeds when deletion in the secret manager fails, so the secret can remain there.

Add a step after the request. Look in the server's log for a failed removal with the credential's ID. If there is one, delete that secret from the secret manager yourself. This differs from the hosted service, where archiving a vault or credential purges its secrets.